**What can I do with invoices and tax documents if I connect Bling to Claude?**

Bling MCP, the Model Context Protocol connector that links a Bling ERP account to Claude, has a capability that its Claude marketplace listing titles "Invoicing & Fiscal (NF-e)." NF-e is the type of invoice that this capability deals with. The listing says that you can verify the status of tax documents, check pending NF-e invoices and monitor fiscal compliance. Three of the plugin's listed tools carry NF-e in their names: `generateSalesOrderNfe`, `authorizeNfe` and `getNfe`. A typical natural-language request would ask Claude which NF-e invoices are still pending.